**`/oauth/device_authorization` on Claude apps gateway**

A POST to `/oauth/device_authorization` is the second check on a new Claude apps gateway, the self-hosted service that signs Claude Code users in through a corporate identity provider. It confirms that the device sign-in flow works and that Postgres is reachable and writable.

```bash
curl -s -X POST https://claude-gateway.internal.example.com/oauth/device_authorization | jq
```

```json
{
  "device_code": "…",
  "user_code": "WDJB-MJHT",
  "verification_uri": "https://claude-gateway.internal.example.com/device",
  "verification_uri_complete": "https://claude-gateway.internal.example.com/device?user_code=WDJB-MJHT",
  "expires_in": 600,
  "interval": 5
}
```

If the request fails, either the gateway can't reach Postgres or the database role can't write, so check the connection string and grants.